**Mailopoly: one connection for mail, messages and agents**

Mailopoly is a plugin listed in the Claude marketplace on claude.com. Its listing makes three claims about what the product does, and they concern email, business messaging and contact between assistants and users.

The first claim is about email. The listing says that Mailopoly connects all of a user's accounts at once and names Gmail, Outlook, Yahoo, iCloud and any IMAP mailbox. The user's AI assistant is then given every one of those accounts through a single connection. On that description, a person with a Gmail address, an Outlook address and an iCloud address would have an assistant that reaches all three by way of Mailopoly.

The second claim extends the same connection beyond email, and it carries a condition. With business channels added to the user's plan, the listing says, the connection also covers Slack, Teams, WhatsApp, Instagram, Messenger, TikTok and X messages. These seven services are tied to the addition of business channels, whereas the email accounts are described without that condition.

The third claim concerns the Mailopoly Switchboard, which the listing presents as the place where a user's agents meet. Through the Switchboard, according to the listing, an assistant can message the user in their inbox and on their phone. It can also ask a question and wait for the answer. This differs in direction from the first two claims: those describe the accounts and messages that an assistant can reach, while the Switchboard describes how an assistant reaches the user.